**Q: Our client-side fallback setup works in one Claude SDK. Porting it to another language is just copy and translate, right?**

Don't count on a direct translation. Client-side fallback on Claude Platform, where another model takes over a refused request, comes as middleware in the SDKs, and that middleware differs by language.

The "Client-side fallback reference" page lists the middleware's names and options in each SDK, so look up the ones for your target language instead of carrying over the old identifiers. It also sets out the middleware's retry rules and describes the language differences. Compare the entries for both SDKs before you port, and note any difference that affects your setup.